**I work in wealth management, not investment banking. Will the use cases in Anthropic's finance guide apply to my side of the industry, or is it all deal teams?**

Wealth management has its own place in it. Anthropic's deployment guide for financial services organizes Claude use cases by sector, in three groupings. Investment banking and private equity form one group, wealth and asset management form a second, and retail and commercial banking make up the third. Anthropic described this arrangement in "Deploying Claude across financial services," the article from May 5, 2026 that introduced the guide.